Caching and pinning each have their own optional field on the toolset that configures a Model Context Protocol (MCP) server in the MCP connector, a beta feature of the Claude Messages API. To fix the tool list that Claude receives, send either the `mcp-client-2026-09-15` or the `mcp-client-2026-11-21` beta header and place a pinned copy of the server's list in the toolset's `tools` array. To configure a prompt caching breakpoint for the toolset, use its `cache_control` object. Both fields sit beside `default_config` and `configs` on the `mcp_toolset`.